**How agent versions work in Claude Managed Agents (Java SDK)**

In Claude Managed Agents, an agent is a persistent object that holds a model, a system prompt and a set of tools. Each version of that object is immutable. When an update changes the agent, the platform leaves the existing version as it was and creates a new one.

The Anthropic Java SDK reaches this beta API through `client.beta()`. An update call carries three things: the agent's ID, the version the agent currently has, and the field being changed. In the code below, `client` comes from `AnthropicOkHttpClient.fromEnv()` and `agent` is the object that `client.beta().agents().create(...)` returned earlier.

```java
import com.anthropic.models.beta.agents.AgentUpdateParams;

var updatedAgent = client.beta().agents().update(agent.id(), AgentUpdateParams.builder()
    .version(agent.version())
    .system("You are a helpful coding agent. Always write tests.")
    .build());
System.out.println("New version: " + updatedAgent.version());
```

Two `version` values appear here, and they mean different things. The one handed to the builder, `agent.version()`, is the version before the change. The one read from the return value, `updatedAgent.version()`, is the version that the update produced, because `update(...)` gives back the updated agent.

A series of such changes leaves a history under one agent ID. The `versions()` sub-resource lists that history, and `autoPager()` lets a plain `for` loop walk through all of it:

```java
for (var version : client.beta().agents().versions().list(agent.id()).autoPager()) {
    System.out.println("Version " + version.version() + ": " + version.updatedAt());
}
```

Every item in the loop offers `version()` to identify the version and `updatedAt()` to say when it was updated.